**Is Claude Managed Agents on Claude Platform on AWS a cut-down edition? A colleague thinks webhooks and scheduling are missing.**

Your colleague is mistaken. Claude Platform on AWS includes agents, environments, sessions, scheduled deployments, credential vaults, memory stores, webhooks, multiagent orchestration and self-hosted sandboxes.

Sessions and self-hosted workers do differ from first-party Claude Managed Agents, in three ways. First, a session can run autonomously, with no user events, for up to 6 hours, and then it needs reauthentication, which any user-role event provides. Second, a session on a self-hosted environment can't attach memory stores and is rejected at creation if it includes one. Third, a self-hosted worker authenticates with AWS IAM (SigV4) or an API key generated in the AWS Console, because environment keys from the Claude Console don't work with this endpoint.